**Checking my notes: a checker agent for output where quality is critical, an orchestrator for clean breakdowns, and agent teams for long independent jobs. Did I get Anthropic's mapping right?**

You did. The summary table in Anthropic's April 10, 2026 post on multi-agent coordination patterns pairs these three as follows:

- Generator-Verifier, where one agent produces output and another accepts or rejects it, fits quality-critical output with explicit evaluation criteria.
- Orchestrator-Subagent fits clear task decomposition with bounded subtasks.
- Agent Teams fits a parallel workload of independent, long-running subtasks.

The conditions are part of each match. Generator-Verifier calls for criteria that are explicit, Orchestrator-Subagent for subtasks that are bounded, and Agent Teams for subtasks that are independent of one another.